**Q: If an MCP tool call gets denied in Claude Code, can I see who said no? I'd like to tell a developer clicking deny apart from a config rule or a hook.**

Yes. Claude Code's `tool_decision` OpenTelemetry event records whether the MCP call was allowed or denied, and whether that decision came from config, a hook, or the user.

To know which server and tool the decision concerned, set `OTEL_LOG_TOOL_DETAILS=1` with the logs exporter enabled. The event then carries a `tool_parameters` payload containing `mcp_server_name` and `mcp_tool_name`. Without that variable, `tool_name` is redacted to the literal `"mcp_tool"` for user-configured servers, so you see the outcome but not the specific tool.